**From suggestions to edits: building developer products on the text editor tool**

Without file access, Claude can describe a fix and leave a person to apply it. The text editor tool, an Anthropic-schema tool for viewing and modifying text files, lets Claude work on the code base itself. Five kinds of product follow from that.

A *debugging assistant* has Claude diagnose a problem in the code and repair it. A *code review system* has Claude examine code and make improvements. A *workflow integration* embeds the tool in an IDE or in a team's development tools. A *format converter* has Claude turn a file of one format into another. An *automated documentation* workflow has Claude document code.

Any of these can be built wherever the tool is offered, which spans seven platforms. One is the Claude API. Three are tied to AWS: Claude Platform on AWS, Amazon Bedrock and Amazon Bedrock (bedrock-runtime). Two are on Google Cloud: Claude Models on Google Cloud (Anthropic managed) and Claude Models on Google Cloud (Google managed). The seventh is Microsoft Foundry.

Such products may also combine the text editor tool with other Claude tools; the bash tool, for instance, runs shell commands with Claude. The text editor tool is versioned, with identifiers such as `text_editor_20250728`, and a developer who combines tools has to ensure that the tool version matches the model named in the request.